**Q: New to this. What does "materiality threshold" mean in the regulatory-legal plugin, and what does it actually control?**

In the regulatory-legal plugin of Anthropic's claude-for-legal repository, the materiality threshold is the part of your profile that decides how significant a regulatory change is considered to be. It sets when a change rises to one of three levels: "notable", "report" or "digest only".

Its practical effect is on `/reg-feed-watcher`, the skill that sweeps your regulators' feeds, because the threshold filters that skill's output. The plugin's README says the plugin learns your threshold so that it doesn't alert on every commissioner's speech. The plugin learns what "material" means to you during the cold-start interview, and you can adjust the setting afterward with `/regulatory-legal:customize`.